The Zoom Apps SDK keeps no queue for messages between a Zoom App's main client instance and its meeting instance. The Zoom plugin's zoom-apps-sdk skill, in Anthropic's knowledge-work-plugins repository, puts the warning this way: "If one instance isn't running, messages are lost (no queue)". A payload sent with `postMessage()` while the other instance is not running is not held for later delivery.